Someone reading the result of an analysis review sees the Overall Assessment first, then a Methodology Review and the Issues Found, each rated High, Medium or Low in severity. Calculation Spot-Checks follow, with every metric labeled "Verified" or "Discrepancy found." The last three parts are Visualization Review, Suggested Improvements and Required Caveats for Stakeholders. Together they form the "Validation Report," the output template of the validate-data skill in Anthropic's Data Analyst plugin.